**Q: Am I right that with Zoom's device login the TV only has to show a web address and a code, and never opens a web page itself?**

Yes. In step 2 of Zoom's Device Authorization Flow, the device shows the user two values returned by `/oauth/devicecode`: the `verification_uri` to visit and the short `user_code` to enter there. The user does that on a phone or computer, so the device needs no browser. In the Zoom plugin's example, `requestDeviceCode()` is the function that makes the device code request, and the display step prints both values:

```javascript
const { device_code, user_code, verification_uri, interval } = await requestDeviceCode();

console.log(`\nGo to: ${verification_uri}`);
console.log(`Enter code: ${user_code}\n`);
```